The `claude-code/hooks/` directory of the GitHub repository anthropics/claude-code-playground is set aside for examples of Claude Code hooks. Its layout is simple: every hook gets a folder of its own. The directory sits beside other kinds of Claude Code setups in the same repository, such as `CLAUDE.md` files, `settings.json` examples, workflows and mods. All of these show how people on the team actually configure Claude Code, and they are personal setups shared as-is, not recommendations.